**What a session on your own machines can attach**

An animation studio wants its shot-review agent to run on its render farm. The plan on the whiteboard lists three attachments per session: a PDF of director's notes, the GitHub repository of pipeline scripts, and a store of remembered feedback. Before coding, the developer checks which of these will be accepted.

Only the third. Claude Managed Agents (beta, `anthropic-beta: managed-agents-2026-04-01`) supports self-hosted environments, those with `type: "self_hosted"`, and sessions in them accept `memory_store` resources alone. The `file` and `github_repository` resource types are rejected there, so the PDF and the repository cannot be attached as session resources.

Timing matters for the permitted type too. A `memory_store` has to be attached when the session is created with `POST /v1/sessions` (`client.beta.sessions.create` in Python or TypeScript). The later-attachment endpoint, `POST /v1/sessions/{session_id}/resources`, does not attach it.